Ramp's way of giving agents data access is a read-only service key for systems such as BigQuery or Datadog. Boris Cherny put that description to Ramp CTO Rahul Sengottuvelu on Office Hours, and Sengottuvelu confirmed it: "That's right." Staff Software Engineer Austin Ray added that Ramp puts "good old fashioned hard controls" on top, following the principle of least privilege, so that an agent is not even given the opportunity to do certain things.